The Sales plugin is an optional part of running a pipeline review in Claude Cowork. It offers the `/pipeline-review` skill as a starting point, but the review does not depend on it. If an admin manages plugins and the Sales plugin is not available yet, the user skips that setup step, because a prompt asking Cowork to score open opportunities, flag at-risk deals and write the review doc works without the plugin.